**Pull Request: Tidy the Ski Resort Concierge's Conditions Tool (Python)**

*Summary.* The concierge uses the Claude API with user-defined tools, which are functions Claude can call and our backend executes. This change renames one tool and rewrites its handler.

*Change 1: rename `weather` to `get_current_weather`.* Guests ask about today's conditions, the season's snowfall and the week ahead. The old name did not say which of these the tool covers. Specific names are the recommended practice for Claude API tools, and the new one makes clear that the tool fetches present conditions.

*Change 2: validate before calling the provider.* The handler used to forward Claude's input untouched. Tool inputs should always be checked before execution, so it now verifies `location` and `unit` first.

*Change 3: replace the bare exception with useful text.* A provider outage previously ended the turn with a stack trace. Claude can adapt when an error message tells it what went wrong, so failures now come back as sentences.

```python
def get_current_weather(tool_input, provider):
    location = tool_input.get("location")
    unit = tool_input.get("unit", "celsius")
    if not isinstance(location, str) or not location.strip():
        return "Missing location. Provide a city and state."
    if unit not in ("celsius", "fahrenheit"):
        return f"Unsupported unit {unit!r}. Use celsius or fahrenheit."
    try:
        return provider.current(location, unit)
    except TimeoutError:
        return "The weather provider timed out, so current conditions are unavailable."
```

*For reviewers.* Please read each returned message from Claude's position and ask whether it gives enough information to retry with corrected input or to explain the gap to the guest.